**Choosing a Bedrock tier without a proxy**

Farah, a cloud engineer, runs Claude Code against Bedrock. Her team wants overnight jobs on one service tier and daytime work on another, and she was about to build a small proxy just to add a header to each request.

The proxy isn't needed. Claude Code 2.1.122 (April 28, 2026) added the environment variable `ANTHROPIC_BEDROCK_SERVICE_TIER`, which selects a Bedrock service tier. It takes `default`, `flex` or `priority`, and Claude Code sends the choice as the `X-Amzn-Bedrock-Service-Tier` header.

Farah sets one value in the overnight job and another in her own shell:

```bash
# overnight job
export ANTHROPIC_BEDROCK_SERVICE_TIER=flex

# daytime shell
export ANTHROPIC_BEDROCK_SERVICE_TIER=priority
```

The variable is specific to Bedrock and requires version 2.1.122 or later.